Board game designers use a rules-checking tool, written in Ruby, that asks Claude to spot contradictions in draft rulebooks. Its author wants to save each response as a readable file for later review and has begun copying fields into a hash by hand.

The Anthropic Ruby SDK already covers that job. Every parameter object and every response object in the SDK inherits from `Anthropic::Internal::Type::BaseModel`, and this parent class supplies the conversion helpers `#to_h`, `#deep_to_h`, `#to_json` and `#to_yaml`.

```ruby
anthropic = Anthropic::Client.new
message = anthropic.messages.create(
  max_tokens: 1024,
  messages: [{role: "user", content: "Check this rule: players draw two cards."}],
  model: Anthropic::Model::CLAUDE_OPUS_5_6
)

File.write("review.yml", message.to_yaml)
File.write("review.json", message.to_json)
```

Parameter objects such as `Anthropic::MessageParam` have the same helpers. The parent class also pretty-prints instances and the classes themselves, which helps when inspecting an object during development.